An ID beginning with `rvn_` in an Enterprise Frontier Safeguards (beta) Case bucket marks a file whose `message` text, capped at 2,000 characters, never quotes a Transcript of the prompt and response. Its purpose shows in `kind.type`, one of `response_requested`, `warning`, or `question`, and its scope in `case_ids`, where an empty list points to the whole organization. Such a file is a Safety Notice:

```json
{
  "schema_version": 1,
  "id": "rvn_01Jt5Yw2MnQx8VbK4zRcHd6F",
  "case_ids": ["rvc_01Hq3Zt8KpWv5NcR2yLbXs7D"],
  "kind": { "type": "response_requested" },
  "created_at": "2026-11-27T18:00:00Z",
  "message": "Anthropic has found no valid response to the Case in case_ids. Review the Case and write your response file before the time in respond_by. If you wrote a valid response file in the last hour, ignore this notice.",
  "respond_by": "2026-11-30T18:42:07Z"
}
```